# Questions and answers: `sshConfigs` and `sshHostAllowlist` in Claude Desktop

**What does each setting do?**
`sshConfigs` adds SSH connections to the environment selector of the Claude desktop app. `sshHostAllowlist` limits the hosts that a Desktop SSH session can connect to.

**Where can they be set?**
The desktop app reads `sshConfigs` from user settings (`~/.claude/settings.json`) or from managed settings, which an organization deploys. Managed connections come from one managed source by default. `sshHostAllowlist` is valid only in managed settings, and the Claude Code CLI doesn't read it.

**Why would an administrator use `sshConfigs`?**
It distributes shared connections to a team, so that the connections appear in each person's selector.

**What does an entry look like?**
The value is an array of objects and is unset by default. Three fields are required in every object: `id`, `name`, and `sshHost`. Two are optional: `sshPort` and `sshIdentityFile`. This entry creates a connection called `Dev VM` for `dev.example.com`:

```json
{
  "sshConfigs": [
    {
      "id": "dev-vm",
      "name": "Dev VM",
      "sshHost": "dev.example.com"
    }
  ]
}
```

**Can a user change a managed connection?**
Only in one respect. A user can select it and choose a personal **Worktree folder** for it. Its other fields can't be edited in the app, and it can't be deleted there.

**What happens if no allowlist is set?**
Unset is the default, and Desktop then allows any host. With a third-party provider, however, SSH sessions are off by default.

**How is SSH turned off?**
Give `sshHostAllowlist` an empty array. If the highest-ranked source sets `managedSourcesBehavior` to `"merge"`, sessions can stay on for hosts listed by another admin source.